After clearing a cancelled project's Slack channel from Claude, an engineer at a robotics company is surprised to find project files still on a machine the company operates, and a note from that channel still present at the workspace level. She suspects that the cleanup failed.

Both leftovers are consistent with a successful channel removal in the Claude Tag API (beta, Claude Enterprise organizations only). Data that can remain includes:

- Some sessions that were restarted or expired, and their transcripts
- Artifacts that a person now owns, or that were published before the channel got its current ID
- Workspace notes that Claude saved from the channel
- Files on self-hosted runners
- The memory and other data of a channel shared across an Enterprise Grid

Her files and note match two of these items. The Claude Tag documentation covers other ways to delete data under "Delete data or request deletion."